An attorney who practices alone and takes cases on contingency worries that a litigation tool will quiz him about board reports he never writes. The `cold-start-interview` skill in the litigation-legal plugin (anthropics/claude-for-legal) is written to avoid that. Solo practitioners get a dedicated path, not a compressed version of the in-house one. It covers caseload, contingency or retainer economics, client expectations and SOL (statute of limitations) tracking, followed by the case-theory and brief-style sections that apply to anyone who drafts. The skill tells Claude not to run the in-house path for solo users, because reserves, ASC 450 and board-memo framing are not the right frame for a solo practice. He gets this path by running `/cold-start-interview` and choosing solo as his role in Part 0.